A data team lead uses Claude Desktop on 3P (third-party deployments) with Google Cloud's Agent Platform and no custom base URL. Two colleagues on the same app version compare notes: one sees tool definitions fetched when needed, the other doesn't. The second colleague has kept a model older than Claude 4.5 selected.

The model is the difference. MCP tool search loads MCP tool schemas on demand instead of inlining every schema into the context window. On Google Cloud's Agent Platform with no custom base URL, it is on by default from Claude Desktop 1.49585.0, and it applies to Claude 4.5 and later models.

The lead should have the second colleague pick a Claude 4.5 or later model. No `toolSearchEnabled` setting is needed on those app versions. On earlier versions tool search is off by default, and `toolSearchEnabled` turns it on.